**Do I have to hook up Slack and Google Drive before the ai-governance-legal plugin will do anything?**

No. The cold-start-interview skill, which onboards you to the ai-governance-legal plugin in Anthropic's claude-for-legal GitHub repository, checks for three kinds of connectors: document storage (Google Drive, SharePoint or Box), scheduled-tasks, and Slack. None of them is required. The core features of the plugin work with file access alone. When a feature depends on a connector you haven't set up, it falls back to a manual step instead of failing silently. Without document storage, for example, you paste policies and assessments into the conversation yourself. The interview tells you which connectors it found so you know which features are running in manual mode.